A doctoral student in combinatorics started a long multi-agent attempt on an open conjecture before leaving the office. In the morning the rounds of questions and answers are over, and she wants to know what still stands between her and a finished document.

The remaining work is what the siege skill of the math-proof plugin for Claude Code (`/math-proof:siege`) calls the proof tail. It begins once the round loop ends, which happens in one of three ways: a `CONCLUDE` verdict from the skill's ledger script, a `TAIL` verdict (the plan step failed three times), or the completion of round MAX_ROUNDS, the setting that caps the rounds. The tail has five lettered steps: (e) draft, (f) refine, (g) select, (h) commit wave and (i) finalize. The last of them produces the final `proof.md`, the run's deliverable, whose Status section says plainly what is and is not proved.